**Task, style and guidelines for each worker**

A worker in the Claude Cookbook orchestrator-workers recipe sees what the user originally asked for, which style it was assigned, and what guidelines the orchestrator wrote for that style. Those three pieces arrive on three labeled lines:

```text
Task: {original_task}
Style: {task_type}
Guidelines: {task_description}
```

The worker is then asked to wrap its finished content in `<response>` tags so that the Python code can extract it. The template that holds these lines and the tag instruction is the constant `WORKER_PROMPT`.